**Q: If Claude works inside Apple's Foundation Models framework now, do I get the whole Claude API from Swift?**

No. Claude for Foundation Models, the beta Swift package that plugs Claude into Apple's framework on iOS 27, macOS 27, visionOS 27 and watchOS 27, conforms Claude to Apple's `LanguageModel` protocol. It can only pass through the Messages API capabilities that this provider protocol is able to express. `respond(to:)`, streaming, guided generation and tool calling fit the protocol, so they work through `LanguageModelSession`. Anything Apple's protocol has no way to represent is unavailable through the package. It is not a general-purpose Messages API client; for direct Messages API access in another language, Anthropic offers Client SDKs.